**How Delight.ai's support agents evolved, and the stages planned next**

Sendbird engineer Clara Park traced the development of Delight.ai's customer support AI agents in an interview with Anthropic. She gave the stages in order without dates.

**Early stage.** The agents were plain RAG chatbots.

**Deflection era.** The industry's goal became keeping tickets away from human agents, with AI resolving the simple ones.

**Full lifecycle of a request.** As models improved at tool calling, longer context, and multi-step reasoning, Delight.ai's agents came to cover whole requests. Park's example was a customer who wants to change a plan, notices an overcharge from last month, and asks to update a payment method, with all three handled in one conversation.

**Planned: Zero-Touch Improvement.** Park called this the biggest next step. Customers depended on Delight.ai to diagnose and deploy fixes at the time, and the plan was a continuously learning agent whose fixes need no human in the loop.

**Planned: voice.** Park described voice as the team's other push. She held that latency in voice is more than a number to track and amounts to the product, since a slight delay is enough to break the sense of a real conversation.

**Planned: memory.** According to Park, most agents on the market still started each conversation from zero. She said an agent ought to know a returning customer's history, including what has already been resolved, and she saw this as moving from a support interaction to a relationship with the brand.